**How do I separate test traffic from real product traffic in my Inference hooks metrics?**

Look at `source.application` in the frame. Connection tests and the automatic circuit-breaker recovery checks both send `config-test`. Common product values are `claude-ai`, `claude-code`, and `cowork`.

```python
# Python; frame is the parsed request body
is_test = frame["source"]["application"] == "config-test"
```

Don't turn those four values into an allowlist. The field is an open string, new values may appear, and your AI security server (the endpoint that returns allow or deny verdicts for a Claude Enterprise organization) must not reject a request because the value is unfamiliar. The field is also advisory and can depend on what the app reports, so it suits counting and routing but cannot carry a security-critical decision alone.